To lift 720p or 1080p generation output to 1080p or 4K, the QuickDesign skill in the claude-plugins-community repository offers a Topaz upscaler under the slug `topaz-video-upscale`. It is billed by the second, with a 60fps multiplier as an optional extra. The skill files the model in the `video_upscale` category, names fal as its provider, and marks its status as post-pipeline, since it belongs after the generated segments have been joined into one video.